**Customers aren't getting our emails, some bounce, and we may switch providers. Can a Claude plugin help?**

The Claude marketplace on claude.com lists one that claims to cover both the troubleshooting and the move: "Transactional Email & Deliverability - Automations.app". According to its listing, the plugin diagnoses missing emails, bounces, SPF, DKIM, and DMARC. A bounce is a message that is returned undelivered, and SPF, DKIM, and DMARC are email authentication standards for a sending domain. On switching providers, the listing's words are "plan a safe provider migration", so what it describes is planning the change from one email provider to another.